**`setting_sources` in `ClaudeAgentOptions` (Claude Agent SDK, Python)**

`setting_sources` is the option of `ClaudeAgentOptions` that determines which filesystem settings the Claude Agent SDK loads. Those settings include slash commands, CLAUDE.md (the agent's persistent memory and instruction file), subagents and hooks. Set it explicitly so that you control what the agent picks up. With the value `["project"]`, only the project's own `.claude/` directory is loaded.

```python
from claude_agent_sdk import ClaudeAgentOptions

options = ClaudeAgentOptions(
    model="claude-opus-5-5",
    cwd="chief_of_staff_agent",
    setting_sources=["project"],
)
```